**The executor's reference duties**

The executor, meaning your application's code that carries out calls from Claude's browser use tool (`browser_toolset_20260801`), owns element references from start to finish. It assigns tags such as `ref_5` when answering `read_page` or `find`, records the node behind each tag (an accessibility-node ID, a stored selector, or equivalent), and operates on that node when the tag returns in a later call. Tags issued for a tab keep their numbers until that tab navigates. Renumbering earlier silently invalidates references Claude still holds.